**Dataset generation with Claude in the evaluation workflow**

Dataset generation with Claude means having Claude write the test cases, or example inputs, that a prompt will be evaluated on. The Claude Academy course "Claude with Amazon Bedrock" presents it as a repeatable process for creating evaluation datasets that match a specific use case, such as the course's prompt for AWS-specific code. It is a foundation for what follows: running the evaluations and then measuring prompt performance.